The **Auto** permission mode in Claude, in which Claude keeps working without asking about each step, can be turned off for a whole organization on Team and Enterprise plans. An admin makes that choice, and admin settings refer to the mode as **Automatically approve**. While Auto is off, members of the organization can't select it. The other mode is **Manual**, where Claude asks before using new tools or opening new sites.